**Q: How do I get our gateway's Opus deployment into the Claude Code model menu with a friendly label? I exported something in my terminal, and my running session didn't change.**

Three environment variables define a custom entry in the `/model` picker: the model ID, its display name, and its description.

```bash
export ANTHROPIC_CUSTOM_MODEL_OPTION="my-gateway/claude-opus-5-5"
export ANTHROPIC_CUSTOM_MODEL_OPTION_NAME="Opus via Gateway"
export ANTHROPIC_CUSTOM_MODEL_OPTION_DESCRIPTION="Custom deployment routed through the internal LLM gateway"
```

Your running session didn't change because Claude Code reads environment variables at startup. Run the exports before launching `claude`, or restart the existing session so that it picks them up. If the `availableModels` allowlist is set, the custom ID has to be in it too.